A `redacted` block is content that only the platform may produce in Claude Managed Agents (beta). It appears as `[{"type": "redacted"}]` when an advisor model, consulted mid-turn by the primary thread, has its advice hidden from the client. The client has no right to send such a block itself. Any event that the client sends with a `redacted` block inside is rejected with a 400 error.